`meeting.rtms_started` is the webhook event that a Zoom RTMS (Real-Time Media Streams) bot waits for in step two of the flow described by the partner-built Zoom plugin's RTMS bot guide, in Anthropic's knowledge-work-plugins repository. With it, Zoom sends the URLs for the signaling WebSocket and the media WebSocket. The guide warns that no webhook means RTMS is unavailable, and that there is no polling fallback.